**We replay stored conversations with documents and citations. On Claude API version `2026-10-21`, some fail with a 400. Are there placement rules for content blocks?**

Yes, two placements are rejected on API version `2026-10-21` with a 400 `invalid_request_error`:

- A `document` block sitting directly in an `assistant` message.
- A `text` block inside a `user` message whose `citations` field is non-empty.

Scan your stored history for both patterns before replaying it. Look at each message's role: under `assistant`, check for `document` blocks placed directly in the message, and under `user`, check `text` blocks for populated `citations`. Retrying won't clear a 400, so the messages need to be corrected.